The prefix hierarchy in Claude prompt caching has three levels, created in a fixed order: `tools` at the base, `system` next, and `messages` last. Every level builds on those that precede it, so a prefix ending in `messages` also covers the system prompt and the tool definitions. To work with this order in a Messages API request, put static content (tool definitions, system instructions, context and examples) at the beginning of the prompt, and set `cache_control` on the block where that reusable content ends.